While writing a Model Context Protocol (MCP) client, Aiko receives a choice field that carries two string lists, one of values and one of labels. She needs to know which shape this is.

It is the earlier enum form, which MCP proposal SEP-1330 (created 2025-08-11) named `LegacyEnumSchema`. In TypeScript:

```typescript
export interface LegacyEnumSchema {
  type: "string";
  title?: string;
  description?: string;
  enum: string[];
  enumNames?: string[];
}
```

The `enum` array holds the values. The optional `enumNames` array holds their display titles and is non-standard. The proposal kept this form supported but marked it legacy. Its doc comment says to use `TitledSingleSelectEnumSchema` instead and warns that the interface will be removed in a future version.

Aiko can handle the shape when it arrives and avoid it in schemas she writes. As SEP-1330 is a historical record, the current MCP specification decides its present status.